`exclude_tools` is an option of `clear_tool_uses_20250919`, the strategy that clears old tool results in the Claude API's beta context editing feature. It accepts a list of tool names, and the tools named there are excluded from clearing. The following Python SDK argument to `client.beta.messages.create`, sent with the `context-management-2025-06-27` beta header, protects the `web_search` tool:

```python
context_management={
    "edits": [
        {
            "type": "clear_tool_uses_20250919",
            "exclude_tools": ["web_search"],
        }
    ]
}
```